**`--permission-prompt-tool` and tools that require user interaction**

`--permission-prompt-tool` is the Claude Code flag that supplies a prompt tool for permission decisions in non-interactive mode. It cannot approve an MCP tool that its server has flagged with `_meta["anthropic/requiresUserInteraction"]` set to `true`. If the prompt tool returns `allow` for such a tool, Claude Code converts the result to a deny, since the prompt has to reach a person. The denial carries this message:

```text
MCP tool requires user interaction; not supported via --permission-prompt-tool
```